**Which Claude model IDs can return thinking blocks? Need the exact strings for an allowlist.**

These model IDs support thinking blocks, the response blocks that hold Claude's reasoning:

- Fable: `claude-fable-5-2`, `claude-fable-5-1`, `claude-fable-5`
- Mythos: `claude-mythos-5-2`, `claude-mythos-5-1`, `claude-mythos-5`, `claude-mythos-preview`
- Opus: `claude-opus-5-6`, `claude-opus-5-5`, `claude-opus-5`, `claude-opus-4-8`, `claude-opus-4-7`, `claude-opus-4-6`, `claude-opus-4-5-20251101`
- Sonnet: `claude-sonnet-5-6`, `claude-sonnet-5-5`, `claude-sonnet-5`, `claude-sonnet-4-6`
- Haiku: `claude-haiku-5-5`, `claude-haiku-4-5-20251001`

Two of the strings end in a date, the ones for Claude Opus 4.5 and Claude Haiku 4.5, so copy those in full. Support doesn't mean that every response has a thinking block: a response can contain none, one, or several in a row.